An operations lead is collecting requests from several teams. Developers want help coding from spec documents, HR wants answers tied to company policy, finance wants fields lifted from invoices, and IT wants internal files to be searchable. She asks whether one document tool is meant for all of this.

The Claude marketplace listing for the Unstructured Transform plugin names five common uses. They are feeding specification PDFs into a coding task, grounding answers in policy or contract documents, building a searchable Q&A corpus over enterprise files, pulling structured fields from forms, invoices or contracts against a JSON schema, and preparing large document sets for a RAG pipeline. Each of her four teams' requests matches one of the first four uses on that list.